Data that a user is not already entitled to see in Bitsight stays out of reach when that user asks Claude about it, as Bitsight's Claude marketplace listing describes. The reason given is that requests go out under the person's own identity, with their subscriptions, access groups, and role-based access controls in Bitsight all respected. This is how the listing characterizes the Bitsight MCP server, Claude's connection to the Bitsight API.